**`limits.max_request_bytes` and `limits.max_url_length`**

`limits.max_request_bytes` in the Claude apps gateway's `gateway.yaml` sets the largest inbound request body the gateway accepts, 32 MiB by default. A request over the cap gets `413`, and the rejection comes before the body is buffered. Raise the value for large file or image requests. A second key in the same block, `limits.max_url_length`, is unset by default. After you give it a value, the gateway returns `414` for an over-long URL.